**It's the same Claude wherever we buy it, so why would Anthropic's HIPAA terms stop at Amazon Bedrock?**

Coverage depends on who operates the platform. Amazon Bedrock and Claude Models on Google Cloud (Google managed) are partner-operated, and the cloud provider is the data processor there. Both fall outside Anthropic's HIPAA readiness, the arrangement for processing protected health information (PHI) under a Business Associate Agreement with Anthropic. For those two, refer to the platform's own compliance documentation.

Watch for similar names. Claude Platform on AWS and Claude Models on Google Cloud (Anthropic managed) are different offerings, where Anthropic is the data processor. HIPAA readiness does apply on those, for the eligible features that each supports and subject to each one's requirements.